**Getting an MCP extension into `specification/beta/<name>`**

Before a Model Context Protocol (MCP) extension can move to `specification/beta/<name>`, it needs a reference implementation in an official SDK, an identified Working Group and identified Extension Maintainers. A proposal covering these comes from the Working Group or from an Extension Maintainer, and it gets the same kind of review as a Standards Track SEP. Acceptance of the proposal is what triggers the move. Under SEP-3392, the lifecycle proposal created 2026-09-25, the required proposal type is an Extensions Track SEP.